The `upgrade` form of the Helm command switches an existing self-hosted Claude Managed Agents install on Kubernetes to `runc`, the standard container runtime, once `cma-values.yaml` names the `runc` RuntimeClass:

```bash
helm upgrade cma kubernetes/chart --namespace cma -f cma-values.yaml --wait
```

Run it from the top directory of the archive for your server's release. Amazon EKS installs carry a warning: this step removes the `gvisor` class, so wait until you are finished with the sessions that use that class.